"How many seats are left?" has a one-number answer, but Grace's ticketing tool returns an object with a single field, because older Model Context Protocol (MCP) rules accepted only objects as `structuredContent`, a tool's structured result.

The `get-count` demo tool for MCP proposal SEP-2106 (created 2026-01-06), one of three added to the `everything` server, shows the simpler shape. It returns a raw number with no wrapping object:

- `outputSchema`, the schema for the result, is `z.number()`, a primitive type at the root.
- `structuredContent` is the direct primitive `42`.

Grace can model her tool on it and return the seat count on its own. Two consequences come with that. Her server must also emit a `TextContent` block with the serialized JSON for older clients. And TypeScript consumers see `structuredContent` typed as `unknown` after the change, so they must narrow it before accessing properties.